`GET /v1/organizations/rbac_roles/{rbac_role_id}/permissions` is the Claude Admin API endpoint that reads the permissions granted by one custom role in a Claude Enterprise (claude.ai) organization. It has two companions: `GET /v1/organizations/rbac_roles` lists the organization's custom roles, and `GET /v1/organizations/rbac_roles/{rbac_role_id}` reads a single role. All three are read-only, and an Enterprise Admin API key with the `read:members` scope is accepted on each of them.